**It feels wrong to click "Link account" for a Google Cloud project that's already linked. Is that really the fix when Refresh says "Couldn't verify access"?**

Yes. Regranting access in Anthropic's Verification Portal reuses the linking flow, and the account stays linked meanwhile:

1. On the **Linked accounts** page, click **Link account** and enter the same account. For a Google Cloud project, type the project ID; the number that the page lists is the wrong value.
2. Run the setup that the portal shows.
3. Click **I've granted access**, then **Verify**.

The refresh can fail because the access was removed, was never set up, or was set up in a way that the portal no longer accepts. If "Account limit reached" appears at **Next**, tell Anthropic support that the account is already linked.